A developer testing a Claude-powered product-manual chatbot keeps a spreadsheet that multiplies input and output tokens by their prices. The app caches the long manual between requests, and the spreadsheet has no columns for cache activity, so its total covers only part of what the trial run recorded.

Pricing a Claude eval run means pricing every field in `usage`, the token counts recorded for each call:

- Base input and output tokens are priced at the model's per-token rates.
- Cache writes are priced at 1.25× the input price.
- Cache reads are priced at their own rate, which differs by model.

The developer takes the counts from the pilot rows (the results of a small trial of the real eval), adds a column for cache writes and another for cache reads, and looks up the cache-read price for the model the chatbot uses. The sum gives the per-case cost.